Matryoshka truncation shortens Voyage AI embeddings that have already been stored. It works on Matryoshka embeddings, the coarse-to-fine vectors made by models with multiple output dimensions, such as `voyage-code-4`. The procedure keeps the leading subset of dimensions and then normalizes each vector back to unit length. This Python code with NumPy cuts `embd`, a list of 1024-dimensional vectors, to 256 dimensions and raises an error on a zero norm to prevent division by zero:

```python
import numpy as np

v = np.array(embd)[:, :256]
row_norms = np.linalg.norm(v, axis=1, keepdims=True)
if np.any(row_norms == 0):
    raise ValueError("Cannot normalize rows with a norm of zero.")
resized_embd = (v / row_norms).tolist()
```